A medical writer looks up a rival's finished trial in the public registry, finds the results tab empty, and is about to note that nothing was released. The asset-comps skill in the anthropics/life-sciences GitHub repository warns against that conclusion. Its Research phase instructions state that ClinicalTrials.gov often has no results posted for a trial even when a paper or abstract exists.

Claude is therefore told to search three more places: PubMed, conference abstracts and sponsor press releases. These searches belong to the skill's rule for writing "Not publicly available", which requires checking the canonical source and running at least one search aimed at disproving the absence. An empty registry entry alone does not meet that rule, and until the extra searches are run the trial's results remain a gap rather than a researched item.